Leaving settings out is the simplest way to satisfy the request rules of Claude Opus 5.6. Omitting `thinking` keeps adaptive thinking on, `tool_choice` defaults to `auto`, and `temperature`, `top_p`, `top_k` and a prefilled assistant turn can each cause a 400 error if present. What remains in Python is a short Messages API call:

```python
client = anthropic.Anthropic()

client.messages.create(
    model="claude-opus-5-6",
    max_tokens=4096,
    messages=[{"role": "user", "content": "..."}],
    output_config={"effort": "medium"},
)
```

Anyone reusing this `client.messages.create()` example should reconsider `max_tokens`, because 4096 sets the output limit low.